**A cleanup task that can wait until after the 0.20.0 upgrade**

Most changes for the self-hosted Claude Managed Agents upgrade to 0.20.0 come before the maintenance window, but one cleanup works on either side of it. Skipping it altogether can leave old secrets sitting in the database or the secret manager. The task is deleting the vaults and credentials that were archived while you ran a release older than 0.20.0.